**Q: Our test suite imports internal modules everywhere. What happens under the Claude Code Migration Kit's code-migration skill?**

A suite like that isn't used as the judge, the skill's term for a check that runs against both old and new code through the public surface. After feasibility is signed off and before Step 1, the skill from Anthropic tells Claude to run `prompts/00b-judge-setup.md`, which builds a portable parity harness. The harness must be validated twice over: against the original code and against deliberately broken code. Claude is then told to stop at that prompt's gate, the sign-off point that ends the workflow, and not to continue into Step 1 on its own.